Because Zoom Phone data has both old and new payload shapes, an integration should include a field-mapping adapter that covers the two. Code that consumes webhooks should be prepared for `call_element` event names and fields, and new features should stay off the legacy v1 call logs. The Zoom Phone 5-Minute Preflight Runbook groups these three points under migration posture; it is part of the Zoom plugin's phone skill in Anthropic's knowledge-work-plugins repository on GitHub.